**Which Claude Code setting allows user namespaces in sandboxed commands on Linux, and does the sandbox still protect me once it's enabled?**

Set `sandbox.allowNestedUserNamespaces` to `true` in Claude Code's `settings.json`. With that value in place, commands running in the sandbox on Linux are allowed to create user namespaces, which tools like Chromium need.

On the second question, you should not count on the sandbox's protection while the setting is enabled. Anthropic warns that code from a sandboxed command can end up running outside the sandbox, and says not to rely on any of the sandbox's restrictions for as long as `sandbox.allowNestedUserNamespaces` is on. The warning covers every one of those restrictions, and Anthropic recommends enabling the setting only where you need it.